**Worked Example: Changing "30 days" to "60 days"**

Suppose a Word document contains "The term is 30 days." and a user wants the number changed to 60 as a tracked change. The docx skill in the resume-generator demo of anthropics/claude-agent-sdk-demos directs Claude through the job as follows.

Claude starts with a readable copy that preserves tracked changes:

```bash
pandoc --track-changes=all path-to-file.docx -o current.md
```

The sentence's line number in `current.md` is useless for finding it later, because markdown lines don't map to the XML structure. Claude instead notes a section or heading number, a paragraph identifier if paragraphs are numbered, a structural position such as "first paragraph" or "signature block", or a grep pattern with unique surrounding text.

With the file unpacked, Claude greps `word/document.xml` to see how the sentence is split across `<w:r>` (run) elements. A script then finds the nodes with `get_node`, makes the edit and calls `doc.save()`. Only the changed text is marked, with `<w:del>` for the deletion and `<w:ins>` for the insertion:

```python
'<w:r w:rsidR="00AB12CD"><w:t>The term is </w:t></w:r><w:del><w:r><w:delText>30</w:delText></w:r></w:del><w:ins><w:r><w:t>60</w:t></w:r></w:ins><w:r w:rsidR="00AB12CD"><w:t> days.</w:t></w:r>'
```

After the document is repacked, final verification converts it to markdown again and searches it using the skill's template:

```bash
pandoc --track-changes=all reviewed-document.docx -o verification.md
grep "original phrase" verification.md  # Should NOT find it
grep "replacement phrase" verification.md  # Should find it
```

Claude also checks that no unintended changes were introduced.